**CMEK and feature availability**

Customer-managed encryption keys (CMEK) do more than change which key protects your data: they also turn off some features. Anthropic keeps two separate lists of the affected features, one covering Claude Platform and another covering Claude Enterprise. When you troubleshoot a CMEK setup, consult the list for the product you use to learn whether a feature is among those that CMEK disables.